**The `/claude-api` skill's updates in Claude Code 2.1.314**

The `/claude-api` skill was updated in two places in Claude Code 2.1.314. Its Datadog setup for API tracing now sends the following header, as the Console does:

```
dd-llmobs-enabled: true
```

Its install instructions for `ant` also changed: they drop the macOS `xattr` step, which was outdated.